"What shape of request does your proxy take?" is the first question a developer at a construction-estimating firm should put to the infrastructure team before connecting a bid-drafting agent. The agent runs on a self-hosted Claude Managed Agents server, and the answer decides its settings.

For a model gateway that the company runs, set `inference.provider` to `gateway` and pick `inference.gateway.format` from three values:

* `anthropic-messages` fits the same requests as the Claude API, but with short-lived tokens, a credential in another header, or the gateway's own model IDs.
* `bedrock-invoke` fits Amazon Bedrock's InvokeModel format.
* `vertex-raw-predict` fits the `rawPredict` format of Claude Models on Google Cloud (Google managed).

The firm's proxy turns out to take InvokeModel requests, so the developer chooses `bedrock-invoke`. A gateway that takes plain Claude API requests with one long-lived credential is the separate case that keeps the default provider.